**Which setup keeps Python variables and helper functions defined between requests? I'm on `code_execution_20250825` and passing the container ID already.**

Reusing the container ID gets you the files. For Claude's code execution tool to carry the Python interpreter state over as well, two more conditions apply: the tool version must be `code_execution_20260120` or later, and you must be using programmatic tool calling from within the sandbox. Your current version supports Bash commands and file operations, so change the tool type:

```json
{
  "type": "code_execution_20260120",
  "name": "code_execution"
}
```

Keep sending the previous response's container ID in the `container` parameter. Claude Haiku 4.5 is an exception. It accepts the newer tool types, but programmatic tool calling and REPL state persistence aren't available on it, so they behave like `code_execution_20250825`.